**Rendering engines of Immersive Mode and Camera Mode**

Immersive Mode in the Zoom Apps SDK Layers API renders on-screen in a standard WebView, and its coordinates are CSS pixels. Camera Mode works differently: it renders off-screen, a technique abbreviated OSR (Off-Screen Rendering), inside CEF, the Chromium Embedded Framework. Its coordinates are raw pixels relative to `renderTarget`. These differences appear in the comparison table of the Layers API reference in the Zoom plugin (anthropics/knowledge-work-plugins).